**Support chat: "My allowlist includes the site, so why can't the agent read it?"**

*Developer:* My Claude Managed Agents agent lists `docs.example.com` in `allowed_domains` for `web_fetch`, yet one fetch returned an error result.

*Engineer:* The agent's per-tool list is one of three possible limits. The others are your organization's settings on the **Capabilities** page of the Claude Console and, for a cloud environment on `limited` networking, its `allowed_hosts`. Which networking mode do you run?

*Developer:* `unrestricted`.

*Engineer:* Then the environment is not involved. Does that URL redirect?

*Developer:* Yes, to another host.

*Engineer:* If your organization has set allowed or blocked domains for web fetch, the first URL and each redirect target must pass the organization's list as well as your agent's lists. Exclusion by any of them yields an error result. You would also get error results if an administrator had turned web fetch off, and in that case the session carries on.

*Developer:* Searches seem thin too. Related?

*Engineer:* Possibly. When the organization restricts web search domains, `web_search` hands the agent only results that satisfy both those restrictions and your per-tool lists. Disabled web search looks different: each call returns an error result, again without ending the session.

*Developer:* If the redirect target is fine with the organization, how do I add it without code?

*Engineer:* Open the agent form in the Claude Console, find the **Built-in tools** card, and edit the domains from the `web_fetch` row. The `web_search` row does the same job for search.

*Developer:* I also want a smaller cap on fetched content.

*Engineer:* That is `max_content_tokens`. Set it in the **Raw** view of the agent's configuration, which is also where `user_location` for search goes.